Two subsidiaries, two login systems: Henrik Aalto's holding company uses Microsoft Entra ID in one office and Okta in the other. He copied one app registration's callback settings into the other and is unsure whether the port belongs there.

For Claude Desktop sign-in to a bootstrap server (an HTTPS endpoint returning per-user configuration) through a separate identity provider with PKCE, the redirect URI depends on the provider:

- **Microsoft Entra ID:** register `http://127.0.0.1/callback` under **Mobile and desktop applications**, and leave the Redirect port field empty, since any local port is allowed.
- **Okta:** register a fixed-port URI such as `http://127.0.0.1:53180/callback` on a **Native** application. Any fixed port works, and the Redirect port field must be set to the registered one.
- **Other OIDC providers:** register `http://127.0.0.1/callback`, and set the port only if the provider enforces an exact-port match.

The Redirect port field is on the **Bootstrap config URL** card.